**What are the last two phases of the oncall-kit setup actually for?**

Anthropic's oncall-kit repository on GitHub, a reference implementation that is not maintained, includes a skill (a markdown instruction file for Claude) called `oncall-setup`, which bootstraps a Claude-assisted on-call in five gated phases. The last two have distinct goals. Phase 3, Validate, exists to prove the drafted triage playbooks against incidents they weren't built from, so that the playbooks face cases that played no part in writing them. Phase 4, Install, exists to turn the on-call on, and it does so narrowest first. Validation comes before installation, and each phase ends at a gate where Claude stops.